While building a per-team chart for a university department, Tomás notices one row with no team attached, and his script throws it away as bad data. That row is real usage. In the Claude API, Get Token Usage By Dimension (`GET /v1/organizations/analytics/usage`) can be grouped by RBAC group, meaning team, with `group_by[]=rbac_group_id`. In that report, a null `group.rbac_group_id` marks the single unassigned row. It covers users who were in no group on that day, and the day is measured in UTC. Tomás should keep the row and label it something like "Unassigned" in his chart, so that usage by people outside every team stays visible.

The endpoint is a beta feature. Calls require an API key with the `read:analytics` scope or an Admin API key, and organizations with HIPAA readiness enabled receive a 400 error.